**Pointing git at the main checkout from an isolated session**

Several tricks make git operate on a different directory: passing `git -C` or `--git-dir`, setting the `GIT_DIR` or `GIT_WORK_TREE` variable, or running `cd` first. In a Claude Code session isolated in a git worktree, a Bash or Monitor command that uses any of these to reach the main checkout is blocked. Detection depends on the command's text, so the block happens only when Claude Code can see the redirect there. This rule is the git-redirect check of worktree isolation.